Halfway through a PHP script for an event-ticketing site, the developer moves from registering a Google Cloud bucket with Claude to telling a workspace to use it. So far he has written no header code at all, and he expects the last step to need none either.

The last step differs. The script sets up customer-owned storage, part of the Enterprise Frontier Safeguards (EFS) beta on Claude Platform, which keeps a workspace's Sealed Safety Data in his company's bucket. The Anthropic PHP SDK adds `anthropic-beta: efs-2026-10-01` on External Storage requests, the ones that deal with Anthropic's record of the bucket. Attaching or detaching the bucket is a workspace request that sets `inference_data_privacy`, and there the SDK leaves the header off.

He has to pass `efs-2026-10-01` to the SDK himself on those calls. The Python, TypeScript, C#, Go, Java, Ruby, and Rust SDKs require the same.